**Strict tools and JSON output formats: recovery means a new thread**

Strict tools and JSON output formats change how you recover on a Claude API message thread (beta, `message-threads-2026-08-12`). If a stream that uses either one drops, treat it as you would a response that fails your schema: run none of its tool calls and stop using that thread. Then send a create request, `"thread": {"type": "create"}`, with the conversation from your own copy. Exclude the problem response, so that the request finishes with the last message you sent.